**During Managed Agents vault credential validation, I only get the token endpoint's HTTP response if the refresh attempt has status `failed`. Is that right?**

That is right. In the beta Claude API for vaults, `BetaManagedAgentsRefreshObject` gives the outcome of a refresh-token exchange attempted during credential validation. Its two fields are typed as follows:

```
http_response: BetaManagedAgentsRefreshHTTPResponse or null
status: "succeeded" or "failed" or "connect_error" or "no_refresh_token"
```

The `status` field records how the refresh attempt turned out, using one of those four values. The nullable `http_response` field holds the captured HTTP error response from the token endpoint, and it is populated only when `status` is `failed`. For `"succeeded"`, `"connect_error"` and `"no_refresh_token"`, the field is not populated.